**Briefing for Administrators: Access to the Claude Sheets Beta**

**What launched.** On November 10, 2026, Anthropic made Claude Sheets available in beta. It is a spreadsheet capability within Artifacts, a feature of Claude.

**Who can get it.** The beta is offered on all paid Claude plans, and it is available on web, desktop and mobile.

**What the defaults are.** The starting state differs between Team and Enterprise plans:

| Plan | Default state of Claude Sheets | Admin action needed |
|---|---|---|
| Team | On | None to make it available |
| Enterprise | Off | Turn it on in Organization settings > Artifacts |

On a Team plan, the beta is already switched on. On an Enterprise plan, it remains off until an admin enables it, and the place to do that is Organization settings > Artifacts.

**What members can do once it is on.** A spreadsheet made in Claude Sheets can be shared. After one person shares a sheet, their team can work on it alongside that person and Claude, so colleagues and Claude edit the same spreadsheet together.

**What to tell members about its limits.** At the beta launch, Anthropic called the spreadsheet functions "simple for now." Members who need all of Excel have two routes: they can export the sheet to .xlsx or CSV, or they can use Claude for Excel.